**A later plugin scan errored, but the earlier result is still returned**

Imagine a plugin version in Claude Enterprise that passed one scan, after which a second scan ended as `errored`. The Plugins API still shows the first result, because among several scans it reports the most recently completed one whenever there is one. A later scan still `processing` is passed over in the same way. The field that behaves like this is `content_scan`, which describes one scan of the served version (the one members get) through `status`, `assessment`, and `reason`. A served version with no scan at all gives `content_scan: null`.